**Lawyers mostly just use one Claude app for reviewing contracts, right?**

Not according to Anthropic. In its May 15, 2026 article, "Deploying Claude across the legal industry," Anthropic said legal teams were running Claude across a wider range of work than contracts alone. The article listed six areas: contract review and redlining, M&A diligence, privacy impact assessments, regulatory monitoring, litigation prep, and outside counsel oversight. It also said that most of these teams were running more than one Claude product to do this work. The products it named were Chat, Claude Cowork, Claude for Microsoft 365, and Claude Platform, each suited to a different kind of task.